**Should I delete my temperature pass-through tests?**

I have tests whose only job was checking that `temperature`, `top_p` and `top_k` get passed through to `messages.create()`. After upgrading the `anthropic` Python SDK to 1.x those arguments raise `TypeError`, so the tests look dead.

**Answer:** Keep them and change what they assert on. Those three sampling parameters left the 1.x method signatures, but pass-through of request parameters can still be tested with ones that remain: `stop_sequences`, `metadata`, `service_tier` and `max_tokens`. A test that used to supply `temperature` and check that it arrived can supply `stop_sequences` or `max_tokens` and make the same check, which keeps it meaningful on 1.x.